**Q: We go through AWS. Are session spending caps usable there, and are they GA on any model yet?**

You can use them on Claude Platform on AWS, but in beta. Session budgets, the hard dollar caps on a Claude Managed Agents session, are in beta on every Managed Agents model, so no model has them as generally available.

Three platforms offer them, each with beta status: the Claude API, Claude Platform on AWS, and Claude Models on Google Cloud (Anthropic managed). The required beta header is `managed-agents-2026-04-01`. The feature is part of the Managed Agents API and isn't available on the Messages API.